**I already run an on-demand compaction loop on the Claude API. How much must I rewrite to preserve recent turns?**

Very little. Keep-tail compaction, the beta variant that leaves the latest turns unsummarized, differs from the ordinary loop in two places. First, the compaction request carries only the older messages, where the ordinary loop sends the entire history. Second, what comes after the compaction block (the summary the API returns) changes: your new history is the returned message followed by the turns you kept, not the returned message alone.

The rest of your code stays. You still check that `stop_reason` equals `"compaction"` before swapping histories, the rules for continuing from a summary apply as before, and each request after the swap is made the same way. The beta header is `compact-2026-09-04`.